Leila leads a team that writes warehouse robot software and often retargets pull requests or rewrites shared branches. She needs to know that a green security check means what it appears to mean.

The Claude Security plugin's CI guide warns that a required check can turn green on a commit whose scan failed. Several of its rules concern the base branch, the branch that a pull request merges into:

- After a change of base branch, do not re-run an older run.
- After a force-push of the base branch, push a commit.
- After a change of base made with `GITHUB_TOKEN`, push a commit as well.

A teammate proposes skipping the job for external branches, meaning branches in another repository such as a fork, to avoid red checks. The guide says not to do that, because a skipped job counts as passing.